A legal operations lead is handed a contract from a supplier he doesn't recognize. He also notices a clause barring the company from discussing what the supplier's AI system can do. He wants to know whether either point clashes with company policy.

Both appear among the common conflicts in the `/vendor-ai-review` skill, part of the `ai-governance-legal` plugin in Anthropic's `anthropics/claude-for-legal` repository. During its AI policy consistency check, the skill has Claude look for these two situations:

- The vendor is missing from the company's approved vendor list, or it appears on the blocklist.
- The company's policy requires disclosure to affected parties, while the vendor's terms impose a confidentiality obligation on AI system capabilities that would prevent that disclosure.

Claude compares the terms with the policy commitments in `~/.claude/plugins/config/claude-for-legal/ai-governance-legal/CLAUDE.md` and flags every mismatch, since either the policy or the vendor's terms must change.